**Three questions that MCP file upload proposals answer**

How does a tool input schema or an elicitation request schema state declaratively that it expects a file? How is the file's content encoded on the wire? What must a host do when handling it? In the Model Context Protocol (MCP), answers to these questions are to be written as specification proposals called SEPs, and producing them is the in-scope specification work of the File Uploads Working Group.